Fewer status notes than expected from a Claude Sonnet 5.6 agent can have two ordinary causes: the turn contains a long chain of tool calls, or the request runs at higher effort. Supported models write fewer progress updates under either condition. Before suspecting the Messages API display setting (`thinking.display` set to `"updates"`, in beta with `thinking-display-updates-2026-08-18`), look at the effort level and at how many calls the agent made in a row. A system prompt that names the moments for an update asks the model for more.